The checker at a construction-estimating software company has two jobs on its to-do list. One reads "confirm this access event is really on record." The other reads "confirm nothing changed since Tuesday." The developer hoped one call would cover both.

Claude Platform's Access Transparency transparency log (beta, read through the Compliance API) has a separate proof for each, both tied to checkpoints, the signed statements that commit to the log's whole history.

An inclusion proof handles the first job. It shows that a specific event is present at its position under a checkpoint.

A consistency proof handles the second. It shows that a later checkpoint is an append-only extension of an earlier one the developer saved, meaning nothing between the two was removed or changed. It needs Tuesday's checkpoint to have been kept.

Verification should run at least daily, and hourly is reasonable.